**How fast does my file host need to be when Claude downloads a file from my connector?**

For downloads through the experimental MCP files extension (`io.modelcontextprotocol/files`), each `GET` to your storage has these limits:

- Your storage must start responding within 30 seconds.
- It must send the body within 30 seconds plus 1 second for each 256 KiB, and deliver at least 1.875 MiB in any 30 seconds.
- The whole `GET` must finish within 290 seconds.

Missing any of them fails the download. Because one request can't run past 290 seconds, very large files depend on storage that answers `Range` requests with `206` and on a download target with `"credentials": "omit"`, which lets Claude fetch the file in parts.